A file path that Anthropic's Compliance API cannot export blocks a `multi_file_format=zip` download of an Artifact's latest version, for Artifacts other than Claude Docs and Claude Sheets. The request should not be retried, and the error is `422` with `file_set_unavailable`. A different failure on `GET /v1/compliance/apps/code/artifacts/{artifact_id}/content` happens when a Doc or Sheet request omits `multi_file_format=zip`, or when the latest version can't come back as one file. Adding the parameter is right if the message says so, and the code is `422` with `multi_file_unavailable`.